**Which agents benefit from a 150K default and 50K floor**

Computer use and deep research agents run for many turns and accumulate very large histories. A conversation that stays under 50K input tokens, by contrast, never reaches even the lowest allowed threshold for API-side summarization. Those two numbers, 150K input tokens when left at the default and 50K at the minimum, define the trigger for server-side compaction, the Claude API beta feature enabled with `compact_20260112`, and explain why it suits long-horizon loops best.